Fifteen minutes after launching a build, an operations analyst sees no new code and wonders whether the agent is working or dead.

The CLAUDE.md of Anthropic's archived riv2025-long-horizon-coding-agent-demo offers four views: workflow runs, the issue's comments, commits on the `agent-runtime` output branch, and CloudWatch logs.

```bash
gh run list --repo KBB99/riv2025-long-horizon-coding-agent-demo --workflow "Agent Builder" --limit 3
gh api repos/KBB99/riv2025-long-horizon-coding-agent-demo/issues/ISSUE_NUM/comments --jq '.[].body[:200]'
gh api "repos/KBB99/riv2025-long-horizon-coding-agent-demo/commits?sha=agent-runtime&per_page=5"
aws logs filter-log-events \
  --log-group-name "/aws/bedrock-agentcore/runtimes/claude_code_reinvent-1eBYMO7kHw" \
  --region us-east-1 --output json
```

The log group name ends in the runtime ID, here the demo's own. Agent subprocess output is visible there via OTEL, in events containing `agent.entrypoint`. The file notes that the agent takes 20-30 min before its first commit, so the logs are the place to look this early.